Automated meeting summaries and AI-assisted document creation were the two Zoom features singled out for "much higher user engagement and satisfaction." The explanation given was that Zoom could quickly integrate new Claude models, which had improved the quality of its AI features "dramatically." The assessment appears in Anthropic's case study on Zoom AI Companion and belongs to Zoom Product Manager Will Siegelin.